# Decision guide: is the full ai-governance-legal setup the right step?

Four questions help a prospective user of the `ai-governance-legal` plugin, part of Anthropic's claude-for-legal GitHub repository, decide how to approach its `cold-start-interview` setup skill.

**Do you run AI governance?** The plugin is meant for use-case triage, impact assessments, vendor AI review and policy monitoring. If your work lies elsewhere, the skill directs you to `/legal-builder-hub:related-skills-surfacer`.

**Do you want your own positions on record?** The 15-minute full setup goes beyond the 2-minute quick one by adding:

- your use-case registry and red lines
- governance tiers
- vendor AI playbook positions
- an escalation matrix
- a house-style template for AI impact assessments (AIAs), extracted from a seed assessment
- AI policy commitments extracted from your actual policy

**Would generic output be enough?** The skill argues that the time is justified because each triage, impact assessment, vendor review and policy-monitor sweep reads the configuration that the interview writes. A generic configuration means a default registry, default red lines, a default vendor-AI position matrix, and a triage in which a resume-screening tool is treated like an expense-anomaly flagger. The skill says the difference comes from telling the plugin whether you are a builder or a deployer, where your red lines sit, and what you require from vendors.

**Might your answers change?** Everything you answer can be changed later. The plugin records your practice, risk calibration and house conventions in a plain-text file that it reads every time. The directory `~/.claude/plugins/config/claude-for-legal/ai-governance-legal/` holds the practice profile (governance tiers, red lines, policy commitments) together with the use-case registry, impact assessments and vendor AI reviews.